**The three-toast limit in Claude Code's fullscreen rendering**

Three is the most toasts that Claude Code draws at a time in fullscreen rendering, so a toast raised by a mod through `$.ui.toast` can expire without ever being shown. A mod with several messages to raise together should deliver them as a single toast. To confirm that expiry was the cause, search the debug log for another line about that toast, one that closes with `left the stack, never drawn`.